"Every normalization applied is logged and reportable" is the second of two hard rules in the join-keys reference of Claude for Manufacturing's `data-consolidate` skill. The data quality report names each normalization rule that fired, states how many records it touched, and gives an example of the before and after. The stated reason is that a silent normalization is indistinguishable from a bug, and the first time a total looks wrong, this log is the only way to tell the two apart.